Records extracted from clinical notes keep whatever protected health information (PHI) those notes held. For that reason Claude is instructed to leave the output folder off shared drives and external systems unless the user explicitly directs otherwise, and to mention that the folder can be deleted when the user has what they need. The folder, `~/.claude/data/healthcare/clinical-note-extract/<run-id>/`, is treated as local working state rather than an archive, and it is where the clinical-note-extract skill in Anthropic's anthropics/healthcare repository offers to save records and report.